**Q: What kinds of MCP server can I hook up in a Claude Code plugin?**

The mcp-integration skill in the plugin-dev plugin (GitHub repository anthropics/claude-plugins-official) lists four server types for the Model Context Protocol (MCP), the protocol that exposes external services as tools inside Claude Code. They are stdio, SSE, HTTP and ws. A stdio server runs as a local process, SSE stands for Server-Sent Events, HTTP covers REST APIs, and ws is the short name for WebSocket. Picking one of these four is the first step in the skill's workflow for adding MCP to a plugin, and the skill's configuration checklist begins by asking whether the server type has been specified.